# Troubleshooting: Stuck at Claude's "Confirm it's you" Screen

This entry covers Claude accounts with two-step verification by text message turned on. On these accounts, signing in with email, Google, or Apple is followed by a request for a six-digit code texted to your phone.

**Symptom: the code never comes, or it's rejected.**
Confirm that your phone can receive text messages. The sign-in screen displays the last two digits of the number Claude texted, so compare them with yours. Read any message under the code box, such as "That code didn't match. Check it and try again." To get another code, click "Send a new code." Where that option is missing, click "Use a different email" or "Start again" and repeat the sign-in.

**Symptom: Claude Mobile won't sign in, or shows "Update the app to sign in to this account."**
Update the app and retry. The minimum versions are 1.261023 for Claude for iOS and 1.261030 for Claude for Android.

**Symptom: you can't receive texts at the number.**
There's no way past the screen without a code, and Support can neither disable two-step verification nor sign you in. If you lost your phone or SIM card but still own the number, your mobile carrier can usually move it to a new SIM card so that codes reach you again. Stay logged in on any browser or app where you're already signed in; those should keep working for now.

**Symptom: you never set this up, or the number isn't one you recognize.**
Another person may have access to your account. Report it to Support through the message icon at the bottom right of any Help Center page. Support can't sign you in without a code in this situation either.